**Server-side compaction: what Claude still knows**

Server-side compaction, a Claude API beta feature (header `compact-2026-09-04`), replaces an agent's older messages with a summary. After that swap, the model handling the conversation, such as `claude-opus-5-5`, knows only what the summary says about those messages. If the summary leaves out a detail, Claude can't get it back. Anything from the old messages that the agent still needs has to be sent again in a later request.